Scrolling two long JSON request bodies side by side, the author of a museum tour guide bot on Claude Haiku 5.5 is trying to spot what changed between turns, because the model's earlier reasoning keeps getting dropped.

The cause is preserved thinking: the Claude API requires the system prompt, tools and messages before a `thinking` block to match what produced it. The `prefix_diff.py` script from the preserved-thinking migration workflow replaces the eyeballing. Run it on the first-break pair, meaning the two requests between which the conversation first broke. It prints one attribution line per edit to content already sent:

```
system[0] changed at char 78
messages[0] (user) content[0] (text) changed
messages[2] (user) content[1] (text) removed
```

Each line is one edit with one site in the bot's code. Here that means three places to inspect: the system prompt, the opening message, and whatever removes text from the third message.